**Q: Since Clinical Trial Forecast sub-agents may have bash, I figured they could just curl a website when they need data. Is that so?**

That is mistaken. The Clinical Trial Forecast skill, in Anthropic's anthropics/life-sciences repository, forbids reaching websites from code, whether with curl, python or any other command. Outside sources come only through the tools that the person allowed.

Bash has a role in handling files. Where the skill's prompts say Read, Grep and Glob, they mean the sub-agent's own file tools for reading a file, searching file contents and listing files by pattern. A sub-agent with no such tools uses bash with `cat`, `grep` and `ls` instead.